**Limits on recognized `relevance` fields**

Each recognized `relevance` field in a Claude Code `marketplace.json` that has a limit must stay within it, for example the 64-character maximum on `topic`. The `relevance` object defines when Claude Code suggests a plugin, but an oversized value does more than disable suggestions. It invalidates the whole plugin entry, and users can't install that plugin from the marketplace until the value is fixed. Running `claude plugin validate` reports the same limits, so it can catch the problem before you publish.